# Ordering rules and hard-to-reverse steps in end customer ZDR

Several steps in offering zero data retention (ZDR) on Claude's Covered Models either have a required order or can't be undone by the vendor alone. The rules below apply when Anthropic has told a vendor that its end customers apply to Anthropic directly.

**Rule 1: on a cloud platform, the account team comes before the terms.** Contact the team before accepting the Platform Zero Data Retention terms, since access might have to be set up first. Plan to keep an organization on the Claude API as well, because user profiles and enrollment links for end customers are still created there.

**Rule 2: an AWS account link is hard to reverse.** Amazon Bedrock vendors need linked AWS accounts and can't unlink them on their own. ZDR can extend across an entire account, so ask the account team how approved end customers' requests should be sent.

**Rule 3: so is a Google Cloud project link.** With Claude Models on Google Cloud (Google managed), the linked projects likewise can't be unlinked by the vendor. ZDR can span a whole project, which is why the project serving end customers without Anthropic's approval must not have it. How to send approved traffic is again a question for the account team.

**Rule 4: notice comes before offboarding.** A vendor that stops offering ZDR to an end customer tells that customer first. Only then does it move the requests to the workspace with 30-day retention, the workspace that serves everyone who isn't approved.